A member of a Claude Team or Enterprise organization looking for whom to ask about access, seats, or managed features can open Settings > Account outside the mobile apps. If the organization has set an internal help contact, the page gives an email address and, when one was entered, a person or team name. These details appear under the heading "Your organization's help contact."